**Our Go code on Opus 4.6 still passes a thinking budget and it works. Is it safe to keep, or will it bite us later?**

It works for now but won't survive an upgrade. `ThinkingConfigParamOfEnabled(budgetTokens)` in the Anthropic Go SDK has three statuses depending on the Claude model:

- Older models: it is the way to enable thinking (minimum 1024, below `MaxTokens`).
- Opus 4.6 and Sonnet 4.6: deprecated.
- Fable / Mythos 5/5.1/5.2, Opus 4.7+ and Sonnet 5+: removed, and sending it returns a 400.

Your Opus 4.6 service is in the middle group, so moving it to Opus 4.7 or later with the budget in place would fail. Opus 4.6 already supports adaptive thinking, so you can switch ahead of time:

```go
adaptive := anthropic.ThinkingConfigAdaptiveParam{}
thinking := anthropic.ThinkingConfigParamUnion{OfAdaptive: &adaptive}
```